List Plugin Shares (`GET /v1/organizations/plugins/{plugin_id}/shares`) in the Claude Plugins API has a rate limit of 300 requests per minute. The limit applies to the organization the key was created in, or to the parent organization if the key has no organization of its own. The endpoint does not get those 300 requests to itself: all Plugins API `GET` requests and validation requests share them. The Plugins API is offered only to Claude Enterprise organizations without HIPAA readiness enabled.